# Worked example: changing MessageRenderer in the Browser Use Demo

A contributor to Anthropic's claude-quickstarts repository refactors the MessageRenderer class of the Browser Use Demo. The demo's test README lists five requests for anyone who adds a feature or refactors, and the contributor takes them in order.

**Add corresponding tests.** Tests for this class are in `test_message_renderer.py`. It already covers initialization, rendering of string, dict and ToolResult messages, conversation history, empty messages, None values, circular references, malformed data, Unicode and special characters, and performance with large messages. For inputs, `conftest.py` offers the fixtures (shared test setup) `sample_messages`, `sample_tool_result` and `edge_case_messages`, and `mock_streamlit` gives a complete Streamlit mocking setup. Its other key fixtures are `mock_browser_tool`, `mock_asyncio_loop`, `mock_environment`, which sets up environment variables, and `clean_environment`, which removes them.

**Ensure all edge cases are covered.** The contributor checks the change against the suite's five categories:
1. Boundary conditions, including messages of 100k+ characters
2. Type mismatches, such as missing or unexpected fields
3. State inconsistencies, such as tools referenced but not in session_state
4. Error conditions: import, asyncio, environment variable, lambda evaluation and Base64 decode errors
5. Performance edge cases: histories of 1000+ messages, content nested 100+ levels, circular references

**Run the full test suite before committing.** The command is `pytest tests/`.

**Maintain more than 95% code coverage.** The contributor confirms that the refactor keeps coverage above that figure.

**Update the README if the test structure changes.** Had the work added a new test file, the README would need that edit.